On a new laptop, a freelance programmer has turned on Kotlin support in Claude Code for a client project. He suspects that something still has to be installed on the machine, and he wants the exact command.

The installation step for kotlin-lsp, Anthropic's Kotlin language server plugin for Claude Code, is to install the Kotlin LSP CLI, the language server's command-line program:

```bash
brew install JetBrains/utils/kotlin-lsp
```

This step matters because enabling the plugin is only one of two conditions. The other is that `kotlin-lsp` is on his `PATH`. With both met, Claude Code can use go-to-definition, find references, hover information, and diagnostics in Kotlin files. For more information about the language server itself, he can go to the Kotlin LSP project at github.com/Kotlin/kotlin-lsp.